When a connector and an export overlap, Claude for Manufacturing needs to know which one wins. It also needs to know how long a request for quote (RFQ) may wait, where production work orders originate, what each cost field means, where part revisions are stored, which record types were checked, and the plant's subsidiary, locations and parts. Onboarding gathers these answers in Step 1, marking an unanswered line **not set** and putting it on the gaps list. They are stored as the profile's ERP scope, whose format `erp-scope.md` defines.